Every new hire at Martin's architecture firm gets an email with a zip file and instructions for loading the firm's proposal-writing workflow into Claude. Half of them never do it.

An owner-provisioned skill replaces the email on Claude Team and Enterprise plans. A skill is a packaged workflow that Claude can use, and provisioning gives it to the whole organization. Only owners can share a skill this way. The owner uploads it directly, so there is no separate approval step. Martin, an owner, opens **Organization settings > Plugins & skills**, clicks "Add," chooses "Upload a skill," and selects a .zip file that includes a SKILL.md file. Both **Cloud code execution and file creation** and **Skills** must already be on in the "Policy" tab. The skill then appears in everyone's skills list. Staff who don't want it can disable it, but they can't remove it.